**My finance background says you always report exact figures. I expect the executive-briefing skill keeps numbers to the dollar, doesn't it?**

It does the opposite. For data presentation, the executive-briefing skill in Anthropic's claude-agent-sdk-demos repository tells Claude to round numbers for readability, and its example is to say "$2.3M" rather than "$2,347,892". Three more instructions accompany that one. Claude should compare figures to benchmarks or previous periods, highlight deltas (changes in a figure) and trends, and use comparisons that resonate. The skill's example of a comparison that resonates is "10x faster" rather than "900% improvement".